**Questions and Answers: Enterprise and Cloud Access to Claude Opus 5.6 and Claude Sonnet 5.6**

*Which cloud platforms carry the two models?*
Anthropic lists three: AWS, Google Cloud, and Microsoft Foundry. Claude Opus 5.6 and Claude Sonnet 5.6 are each available on all of them.

*Why might someone on a Claude Enterprise plan be unable to use the models?*
The Enterprise default for both Opus 5.6 and Sonnet 5.6 is off, so the organization may not have enabled them.

*Who can change that, and where?*
An owner can turn the models on. The control is in Organization settings > Models.

*What did Anthropic say about January 5?*
In announcing the two models, Anthropic named January 5 as the day when Enterprise access and defaults would update. The update was to be based on each organization's current settings.

*Could an organization avoid that update?*
Yes. Anthropic said the update would apply unless an owner opted out first.

*Is Zero Data Retention offered?*
Zero Data Retention, abbreviated ZDR, is available with Claude Opus 5.6 for eligible enterprise customers.

*Through which routes can an eligible customer get Opus 5.6 with ZDR?*
Anthropic gives two. One is the Claude Platform. The other is cloud platforms that have a relationship with Anthropic or with its partners. The condition that the customer be an eligible enterprise customer applies on either route.